Lucas works in VS Code all day with the Claude Code extension. He keeps pressing Escape by habit and stopping Claude mid-task, his own message stays stuck at the top of the chat, and he would like to branch a conversation to try another approach.

Claude Code 2.1.330 added VS Code features for each:

- `claudeCode.escapeStopsClaude`: turned off, Escape does not stop Claude.
- `claudeCode.pinPrompt`: lets his message scroll away instead of staying pinned.
- `/fork`: forks a conversation after its last reply.

The release also added `claudeCode.contextUsageThreshold`, which controls when the context indicator shows, and `/workflows`, which opens the agent map with running workflows. To fix the Escape habit, Lucas turns the setting off:

```json
"claudeCode.escapeStopsClaude": false
```